Reviewing a pull request for a museum audio-guide site, a developer notices that a colleague redrew the Claude mark by eye in a slightly different orange and put it after the label. Claude Platform OAuth (beta) supplies the logo in the sample HTML of both Claude buttons, the sign-in button and the Linked billing button. It is an inline SVG that comes before the words. Its attributes are `viewBox="0 0 24 24"`, `width="20"`, `height="20"` and `aria-hidden="true"`, and its path is filled with `#D97757`.

```html
<a class="claude-button" href="/auth/claude">
  <svg xmlns="http://www.w3.org/2000/svg" viewBox="0 0 24 24" width="20" height="20" aria-hidden="true">
    <path fill="#D97757" d="..."/>
  </svg>
  Continue with Claude
</a>
```

The `d` value is shortened here and should be copied whole from Anthropic's sample. The reviewer should request that swap, since the button's colors and the logo's size compared with the words are not changeable.